The ad-manager skill's ad copy reference, `reference/ad_copy.md` in Anthropic's Small Business plugin, sets a length limit for ad body copy: under 40 words on most placements. The reason it gives is that people are scrolling. The limit applies to the body text and is stated for most placements rather than for all of them.